A documentary maker has come home with many hours of recorded interviews and wants a first cut that she can take into her usual editing software to finish by hand. Eddie AI, a plugin listed in the Claude marketplace, is aimed at that job. According to its listing, it can "Turn hours of interview footage into a cut you can finish in Premiere Pro, Resolve or FCP." Resolve here is DaVinci Resolve, and FCP is Final Cut Pro. The result is therefore a cut for her to complete in whichever of those three editors she uses. To get there, she uploads her footage to Eddie, gives Claude the project link and asks for the edit she wants.